**Tuning for the tail**

Tuning for the tail is what happens in eval hill-climbing, the cycle of editing a Claude-powered app and re-scoring it, when the train slice was filled with low-scoring cases. The analyzer, which reads train transcripts to propose changes, meets only pathological examples and shapes its fixes around them. Such cases also regress toward the mean when re-run, so their scores tend to rise anyway. The telltale pattern is a healthy gain on train next to a flat score on the held-out test set.